CARM stands for Community Accountability Reporting Mechanism, the community feedback mechanism run by the humanitarian organization Prosper Global. Through it, program participants and the people living around them can ask a question, offer a suggestion, or report a problem, including safeguarding concerns and complaints about staff conduct. Reports reach CARM by hotline, form, help desk, or in-person conversation, and very often in one of dozens of local languages, among them Burmese, Ukrainian, Spanish, and French.